# What an Added Directory Brings to a Claude Code Session

Claude Code starts with access to the directory it was launched in. Adding another directory, with the `--add-dir` flag at startup or the `/add-dir` command during a session, widens the set of files Claude can read and edit. It does not turn that directory into a second configuration root. Most of what sits in its `.claude/` folder is never discovered, and only a short list of exceptions loads.

| Item in the added directory | Behavior |
| :- | :- |
| Skills in `.claude/skills/` | Loaded, with live reload |
| Command files in `.claude/commands/` | Loaded, no live reload |
| Subagents in `.claude/agents/` | Loaded, no live reload |
| `.claude/settings.json` and `.claude/settings.local.json` | Only the `enabledPlugins` and `extraKnownMarketplaces` keys, and in some cases Claude Code skips even these |
| CLAUDE.md files, `.claude/rules/`, `CLAUDE.local.md` | Only with `CLAUDE_CODE_ADDITIONAL_DIRECTORIES_CLAUDE_MD=1` |

A name clash between commands is settled in favor of the project. If the added directory and the project both define a command with the same name, Claude Code runs the project's version.

The CLAUDE.md row is off until the environment variable is set. To pick up those files from a shared folder, launch like this:

```bash
CLAUDE_CODE_ADDITIONAL_DIRECTORIES_CLAUDE_MD=1 claude --add-dir ../team-kit
```

`CLAUDE.local.md` has one more condition: the `local` setting source must be active. That source is enabled by default, so the condition matters only when it has been excluded.